A demand generation manager, Ingrid, is less interested in static directories than in signs of activity: which firms are showing interest, visiting websites or appearing in the news. She is comparing Claude add-ons and wants to see whether any tool names point to that kind of data.

The D&B Hoovers connector in the Claude marketplace has several that do. Its tool list includes `BomboraIntentTool`, `VisitorIntelligenceTool`, `NewsAndTriggersTool` and `TechnologiesInUseTool`. The listing's description names similar data types: buyer intent, website visitor intelligence, news, trigger events and technologies in use. The list also contains `IndustryOverviewTool`, `ProximityTool` and `UCCFilingTool`. These seven are among the connector's 24 tools, and Ingrid can enter them by exact name in her comparison sheet.